To save time, the developer of a deployment helper tries to approve a tool call in advance by placing the approval among a new session's opening events. The create request fails.

In Claude Managed Agents (beta), `initial_events` is the array of events sent when a session is created, and it takes only `user.message` and `user.define_outcome`. Three event types respond to an agent turn: `user.tool_confirmation`, `user.tool_result`, and `user.custom_tool_result`. None is accepted at creation, because no agent turn exists yet. `user.interrupt` is refused as well, since there is no turn to stop.

One more type can catch a developer who copies a list from a scheduled deployment. The `initial_events` of a scheduled deployment accept `system.message`, but those of a session don't. He should remove the confirmation from the list and seed the session with the user's message.